With Claude Fable 5.2, a prompt for tool-heavy work should request two kinds of user-facing text: an opening line and regular updates. The opening line matters because this model might issue its first tool call without saying what it is about to do. The regular updates matter because it sometimes writes few progress messages across a long run of tool calls. Asking for both covers the start of the turn and the stretch that follows.